**Questions and answers: JSON values and parsing in early Anthropic Java SDK releases**

*When could Java callers first put arbitrary JSON into a request body?*
The Anthropic Java SDK (`anthropic-sdk-java`) allowed this in 0.1.0-alpha.7, released on 2025-01-14. The feature was described for top-level body params.

*How does code reach the `JsonField` behind a body param?*
`JsonField` is an SDK type associated with body params, and getters for it were exposed in that same 0.1.0-alpha.7 release.

*Can a nullable field be given null?*
Yes. From 0.1.0-alpha.7, a nullable field could be passed either null or an optional.

*What changed for `JsonField#asX()`?*
Version 0.3.0 (2025-02-21) supported these methods for known values. It was also the release that removed checked exceptions from the client and added `onCompleteFuture()` to `AsyncStreamResponse`.

*Which release improved message roundtripping?*
That was 0.1.0-alpha.9 (2025-01-22), which made roundtripping more robust. Its other feature was support for the results endpoint.

*Did response parsing get any performance work?*
It did in 1.1.0 (2025-04-03). The release's performance improvement was to cache the parsed type in `HttpResponseFor`.

*In what order did these changes arrive?*
Request-side flexibility came first, in 0.1.0-alpha.7. Roundtripping followed eight days later in 0.1.0-alpha.9, the `asX()` support came in February with 0.3.0, and the caching change landed in April with 1.1.0.